**Q: I assumed the scroll distance for the Claude Messages API browser `scroll` tool was in pixels, so I planned to pass 500. Is that OK?**

No. The `scroll_amount` field of the browser `scroll` tool counts scroll-wheel notches, not pixels. Its minimum is 1 and its maximum is 10, so 500 falls far outside the allowed range. The field is optional, and the default is 3 notches. Pixels appear elsewhere in the input: the `x` and `y` of the coordinate `target` locate where in the viewport the scroll happens. An input for the largest allowed upward scroll looks like this:

```json
{
  "scroll_direction": "up",
  "target": {"type": "coordinate", "x": 200, "y": 150},
  "scroll_amount": 10
}
```